The Server/API layer is one of six layers in the light-theme color palette of the code-map template, part of the playground skill in Anthropic's Playground plugin. A code map is an interactive SVG diagram of a codebase in which each component appears as a node. Server/API covers Express routes, middleware and handlers, and the node fill assigned to it is #fef3c7, which the palette labels amber-100.